Gallery view, virtual background and 720p video in the Zoom Meeting SDK for Web all share one requirement, which is met by serving the COOP/COEP headers `Cross-Origin-Opener-Policy: same-origin` and `Cross-Origin-Embedder-Policy: require-corp`. What those headers make available is SharedArrayBuffer. The Zoom plugin for Claude shows a check that warns when it is missing:

```javascript
const sabAvailable = typeof SharedArrayBuffer === 'function';

if (!sabAvailable) {
  console.warn('HD features require SharedArrayBuffer');
  console.warn('Enable COOP/COEP headers on your server');
}
```